Legacy ZDR appears in the data handling terms of Claude Managed Agents (beta) as one half of a narrow exception. ZDR stands for zero data retention, and Managed Agents is marked "Not eligible" for it. The exception is self-hosted Managed Agents under Legacy ZDR. Both conditions belong to it, so self-hosting without Legacy ZDR does not qualify, and neither does Legacy ZDR when Managed Agents is not self-hosted.